Typing "/" and picking a saved workflow from the list reruns a browser task without writing the prompt again. To get a workflow into that list, wait until a prompt has worked well, then ask Claude to save it under a name such as "prep-tomorrow." In the Claude in Chrome extension, the saved workflow is called a skill; people who still have the classic side panel save a shortcut instead.